**I assumed `{"type": "adaptive"}` would work for thinking via the OpenAI SDK, but Claude gives me a 400. Is adaptive thinking blocked?**

That value is rejected. Anthropic's OpenAI SDK compatibility layer for the Claude API answers with a 400 error when `thinking` is `{"type": "adaptive"}`.

Adaptive thinking can still occur through a conversion. Some models refuse the `enabled` type in the native Claude API, and for those models the layer turns `enabled` into adaptive thinking. You must still include `budget_tokens` in that case, though the number changes nothing:

```json
{"type": "enabled", "budget_tokens": 2000}
```

For Claude 5 and later models and Claude Mythos Preview, simply omit `thinking`, since it is on by default.